A bug to fix and tests that expose it are both supplied to the agent in the Claude Managed Agents issue-to-PR cookbook, `CMA_orchestrate_issue_to_pr.py`. The faulty function is `slugify()`, and the accompanying tests fail because they catch its bug. In the cookbook's orchestrate example data, part of the anthropics/claude-cookbooks repository on GitHub, this code is spread across `src/url_utils.py`, `src/blog.py` and `tests/test_urls.py`.